A GitHub repository cloned for a Terraform-managed deployment is on its default branch unless the configuration asks for something else. Another branch is requested by putting its name in `branch.name`, and a specific commit is requested through `commit`, whose `sha` is the full commit SHA. The Anthropic Terraform provider nests both choices under `resources.github_repository.checkout` in the `anthropic_beta_deployment` resource.

```terraform
checkout = {
  commit = { sha = "<full-commit-sha>" }
}
```